`npm uninstall -g` removes an npm global install of Claude Code, which is one way to clear extra copies when several are installed:

```bash
npm uninstall -g @anthropic-ai/claude-code
```

The legacy local npm install is removed differently, by deleting its directory. On macOS and Linux:

```bash
rm -rf ~/.claude/local
```

In Windows PowerShell:

```powershell
Remove-Item -Recurse -Force "$env:USERPROFILE\.claude\local"
```

The recommended installation to keep is the native one, since multiple installations can cause version mismatches or unexpected behavior.